**Q: Do web search and streaming need separate calls in the Anthropic Python SDK? I figured I'd have to wait for the search to finish and then stream the answer.**

One streaming call covers both. Create an `anthropic.Anthropic()` client, open `client.messages.stream(...)` in a `with` block, and include the web search tool in `tools` beside `model`, `max_tokens` and `messages`. This example uses Claude Opus 5.6:

```python
client = anthropic.Anthropic()

with client.messages.stream(
    model="claude-opus-5-6",
    max_tokens=1024,
    tools=[{"type": "web_search_20250305", "name": "web_search", "max_uses": 5}],
    messages=[
        {"role": "user", "content": "What is the weather like in New York City today?"}
    ],
) as stream:
    for text in stream.text_stream:
        print(text, end="", flush=True)
```

Looping over `stream.text_stream` yields the text as it arrives. Passing `end=""` keeps the pieces joined without added newlines, and `flush=True` makes each piece show up right away.